A small agency has an agent that fills in web forms by controlling a screen. Its developer moves the agent to Claude Haiku 5.5 on the Claude API, reusing a request template that names backup models and declares an older screen-control tool. The request fails with a 400, and the template holds two separate causes.

One is the `fallbacks` list. Claude Haiku 5.5 has no server-side fallback, so sending that list returns a 400, and the developer has to delete it.

The other is the `tools` entry of type `computer_20250124`. On the Claude API and on Google Cloud, Claude Haiku 5.5 rejects that type with a 400. The developer replaces it with the type that the model expects:

```
{type: "computer_toolset_20260801"}
```